**Picking up a running session after a dropped connection (Ruby SDK)**

When a Ruby process loses its link to a Claude Managed Agents (beta) session mid-run, it needs both the history and whatever comes next. The order matters: start the live stream so it buffers, page through past events recording their IDs, and only then read live events. Since an event can appear in both places, compare IDs and drop repeats. The calls involved are `stream_events` and `events.list(...).auto_paging_each`.

```ruby
require "set"

stream = client.beta.sessions.events.stream_events(session.id) # buffering
seen_event_ids = Set.new
client.beta.sessions.events.list(session.id).auto_paging_each { |past| seen_event_ids << past.id }

stream.each do |event|
  next if seen_event_ids.include?(event.id)
  seen_event_ids << event.id
  # handle the event
end
```